**`messages.N.output_config: Extra inputs are not permitted`**

This 400 error comes from the Claude API when a request attempts a per-message effort change without the required beta header. Per-message effort is the beta feature in which a `system` message sets a new effort level through `output_config.effort`. In the error text, `N` is the index of that `system` message within `messages`. Sending the `mid-conversation-output-config-2026-07-01` beta header removes this cause of failure.